Kenji, a data engineer at a company on Claude Enterprise, notices that the `/effort` picker in Claude Code lists fewer choices after he changes models. A teammate using the same model sees more choices than he does, and Kenji assumes his installation is broken.

Both observations match how organization effort limits work. Admins on Claude Enterprise plans set a maximum effort level for each custom role (Claude Code v2.1.195 or later), and levels above that cap are left out of the picker. Caps are per model, so switching models can change which levels are available.

Roles can account for the difference between the two engineers. When several of a member's roles grant the same model, the least restrictive cap applies, so a teammate holding an extra role with a higher cap gets more levels. If the `maxEffortLevel` managed setting also applies to that model, the lower of the two caps wins.